Every morning, a solo developer of a podcast show-notes tool runs a small script that exports credentials into her shell before she touches Terraform. She would like to retire the script.

For hands-on runs against the Claude API, she can sign in with the `ant` command-line tool:

```bash
ant auth login
terraform plan
```

A profile is a saved credential with a name. Each `ant auth login` makes its profile the active one, and the Anthropic Terraform provider finds the active profile without any environment variable being set. Nothing has to be exported between the two commands.

One leftover from the old script could interfere. A variable earlier in the provider's credential lookup order, such as `ANTHROPIC_API_KEY`, wins over a login, so she unsets it. If she later logs in under another profile, that newer profile becomes the active one.